Work done in the closed Claude Science desktop app can be brought into Claude as a copy, now that Claude Science is part of Claude. An admin may have to permit it beforehand if the user is on a Team or Enterprise plan. The place to add the copy, and to find answers to questions about the move, is claude.ai/move-claude-science.